**Q: I'm writing my first handlers for Claude's computer use toolset. A `screenshot` call came in with empty input. Is that a bug? And how does Claude hover or find out where the pointer is?**

Empty input is correct. In `computer_toolset_20260801`, the `screenshot` member takes no parameters (`{}`); you capture the full display and return it as an image.

`cursor_position` also arrives with `{}`. Its result is text giving the cursor's current `[x, y]` position in screenshot pixels, for example `X=512, Y=384`.

Hovering uses `mouse_move`, which takes a `coordinate` of `[x, y]` and moves the cursor there without clicking:

```json
{
  "type": "tool_use",
  "id": "toolu_...",
  "name": "mouse_move",
  "toolset_name": "computer",
  "input": { "coordinate": [500, 300] }
}
```